# How to follow a read-then-edit sequence on a large file

This how-to covers the `Read` and `Edit` tool payloads in the Claude Agent SDK for Python, for an application that tracks Claude's work on a long source file.

**1. Recognize a whole-file read.** The only required `Read` input is `file_path`, an absolute path.

```python
{"file_path": "/srv/app/handlers.py"}
```

**2. Check for truncation.** In a result whose `type` is `"text"`, the `file` object reports `filePath`, `content`, `startLine` (where the content begins), `numLines` (how many lines came back) and `totalLines` (the length of the file). If `truncatedByTokenCap` is present and True, the read went over the token cap and `content` covers only the first page.

**3. Recognize a ranged read.** Two optional integers narrow the request: `offset` is the line number to begin at, and `limit` is how many lines to read.

```python
{"file_path": "/srv/app/handlers.py", "offset": 400, "limit": 200}
```

**4. Inspect the edit request.** `Edit` takes an absolute `file_path`, the `old_string` to replace and the `new_string` to put there. A rename across the file needs `replace_all` set to True, because the flag defaults to False.

```python
{
    "file_path": "/srv/app/handlers.py",
    "old_string": "fetch_user",
    "new_string": "load_user",
    "replace_all": True,
}
```

**5. Verify the result.** Remember that the output keys are camelCase. `filePath`, `oldString` and `newString` describe what was done, and `replaceAll` confirms whether every occurrence changed. A True `userModified` means that the user altered the proposed edit before accepting it. `originalFile` gives the pre-edit contents, but test it for None before using it.